**Windsor.ai for Shopping Feeds: an overview**

Windsor.ai for Shopping Feeds is a plugin in the Claude marketplace. Its purpose is to find and fix problems with product feeds and Shopping ads from inside Claude, working through Windsor.ai. A product feed is the set of product data that a merchant supplies to an advertising or shopping platform.

The plugin places eight data sources on one server. Three are advertising platforms: Meta Ads, Google Ads and Microsoft Ads (Bing Ads). Three are other Google services: Google Analytics 4, Google Search Console and Google Merchant Center. The last two are the store platforms Shopify and WooCommerce. The connector included with the plugin is named Windsor Shopping, and it connects to mcp.windsor.ai.

According to its marketplace listing, the plugin shows several kinds of information. It identifies which products are disapproved or demoted and gives the reason. It breaks product status down by country and destination. For each product it also reports spend, revenue and ROAS (return on ad spend) in Google Shopping and Performance Max, Microsoft Shopping and Meta catalog ads, and it sets those figures next to free listing clicks.

Six skills come with the plugin, each named for the platform that it covers:

- facebook-ads
- google-ads
- google-analytics-4
- google-merchant-center
- google-search-console
- microsoft-ads

The list of skills is shorter than the list of data sources. Shopify and WooCommerce are among the eight sources on the server, but neither has a skill named after it among the six.